# Worked example: moving a .NET app from Anthropic C# SDK 12.60.0 to 13.11.0

A team's app uses the `Anthropic` package directly and through an internal helper library compiled against 12.60.0. One component sends requests through `AnthropicBedrockClient`.

**Step 1: list the gains.** Version 13.5.0 (2026-11-04) added exception classes for HTTP statuses and API error codes, error details types, new error type values and an `ids` filter for listing workspaces. The team's logs can now record `Body`, `Type`, `ApiMessage`, `ErrorCode` and `Details` from `AnthropicServiceException`, plus `RequestID` and `WorkspaceID` from `AnthropicApiException`. Version 13.7.0 (2026-11-09) added the models `claude-fable-5-2` and `claude-mythos-5-2`.

**Step 2: run the app.** Building the client throws `AnthropicException`. Since 13.11.0 (2026-11-19), the SDK rejects an app containing a library compiled against another major version of `Anthropic`, and the helper targets major version 12. Such a library can misbehave without reporting an error.

**Step 3: choose a remedy.** One developer suggests this line ahead of client construction:

```csharp
AppContext.SetSwitch("Anthropic.CheckAssemblyVersionCompatibility", false);
```

It turns the check off when called before a client is built, but the helper could then go wrong unnoticed. The recommended remedies are upgrading the library or rebuilding it. The team owns the helper, so it rebuilds and leaves the check on.

**Step 4: compare request bodies.** Version 13.10.0 (2026-11-17) stopped `\uXXXX`-escaping most non-ASCII text and characters such as `<` and `&`, yet the `AnthropicBedrockClient` bodies still show escapes. That is expected: in 13.10.0, bodies rewritten by the SDK stayed escaped, covering `AnthropicVertexClient` and `AnthropicBedrockClient` requests and some requests through `AnthropicBedrockMantleClient` and `BetaRefusalFallbackHandler`.